Priya, a junior C++ developer, has inherited a Windows meeting client and cannot see why some objects sit one call away from startup while others take four hops to reach. The singleton-hierarchy guide for the Zoom Windows Meeting SDK, part of the Zoom plugin in Anthropic's knowledge-work-plugins repository, assigns a design purpose to each depth.

Level 1 holds services, which exist for lifecycle management: they are created once and destroyed at cleanup. Level 2 holds controllers, which group features, with one controller per domain. Level 3 holds helpers, which give role-based access, so a host and an attendee get different helpers. Level 4 holds batch helpers, a performance optimization that replaces N individual calls with one bulk operation.

Breakout rooms show all four depths: the service `IMeetingService`, the controller `IMeetingBOController`, the helper `IBOCreator`, and the batch helper `IBatchCreateBOHelper`.